**Q: What inputs does the disable-key call need? Params, headers?**

The Claude API's Disable API Key endpoint, `POST /v1/organizations/api_keys/{api_key_id}/disable`, has a single path parameter, `api_key_id`. It is a string holding the ID of the API key you want to turn off, for example `apikey_01BcDeFgHjKmNpQrStUvWxYz`. You pass the key's ID here, which is the `id` field of its `APIKey` object.

On the header side, the endpoint accepts `anthropic-version`, a string, and it is optional. If you include it, it looks like this:

```
anthropic-version: 2026-10-21
```